**Code review: scoring inside `run_test_case`**

The change under review adds syntax checking to a Python evaluation of prompts sent to Claude through Amazon Bedrock. The project already has `grade_by_model`, a model grader whose result includes a `"score"`, and three validators (`validate_json`, `validate_python`, `validate_regex`) that return 10 for text that parses and 0 otherwise.

Submitted code:

```python
model_grade = grade_by_model(test_case, output)
model_score = model_grade["score"]
syntax_score = validate_python(output)

score = model_score
```

**Comment 1: the validator is hard-coded.** The dataset mixes Python, JSON, and regex tasks, so each case needs the matching check. Have the dataset generation prompt add a `format` field set to "json", "python", or "regex", as in `{"task": "Description of task", "format": "python"}`. Then select the validator from that field:

```python
def grade_syntax(output, test_case):
    if test_case["format"] == "json":
        return validate_json(output)
    if test_case["format"] == "python":
        return validate_python(output)
    return validate_regex(output)
```

Note that the regex validator handles every value other than "json" and "python".

**Comment 2: `syntax_score` is computed and then discarded.** The two grades should be merged. A simple approach is their average:

```python
model_grade = grade_by_model(test_case, output)
model_score = model_grade["score"]
syntax_score = grade_syntax(output, test_case)

score = (model_score + syntax_score) / 2
```

**Comment 3 (non-blocking): weighting.** The average treats content quality, which the model grader measures, and technical correctness, which the code grader measures, as equally important. If one of them matters more for this use case, the weighting can be adjusted.